Avoiding switches between multiple tools is the benefit that one Claude marketplace listing attaches to a list of development jobs. Those jobs are backend creation, database and storage management, application deployment, task automation, and integration with both Zoho and external services. The plugin said to make them easier is Catalyst by Zoho, and the claim comes from its own listing.